**What happens to existing actions and listeners in the email agent demo**

Developers who already wrote actions or listeners for the email agent demo in the `anthropics/claude-agent-sdk-demos` repository can keep them when the proposed UI state and component system arrives. That code goes on working, because the design only adds things: `ActionContext` and `ListenerContext` retain their existing properties and receive a new `uiState` property for reading and writing persistent data. The migration path of the demo's UI State and Components Specification states this as two points, backward compatible and no breaking changes.